A smart-home hub routes Claude's tool calls through a table that maps tool names to device functions. Its developer worries about two failures: a name that isn't in the table, and arguments that don't fit the function. He wants to know precisely what he can rely on.

Strict tool use on the Claude API, enabled by `strict: true` in a tool definition, makes two promises. First, the `input` field of a `tool_use` block (the content block that carries a tool call) strictly follows that tool's `input_schema`. Second, the tool `name` is always valid, meaning it comes from the tools provided in the request or from server tools.

Both promises carry a condition: they are given for responses whose stop reason is `tool_use`. The hub should therefore check the stop reason before it dispatches a call to a device function.